Meridian Connector for QuickBooks is a plugin listed on the Claude marketplace. Its tagline is "Make changes to QuickBooks Online from within Claude." According to its listing, the connector lets Claude securely read from and write to QuickBooks Online, so Claude can both look at data held in QuickBooks Online and make changes to it.